A hiking app accepts trail-sign photos of every shape, from wide vistas to squares. Its developer wants one rule for how far Claude will shrink each upload, so that pins placed on sign text line up.

For images sent to the Claude API, Claude picks the largest size that keeps the aspect ratio and meets two limits together. The edge limit caps the length of either side. The visual token limit caps the image's cost, `⌈width / 28⌉ × ⌈height / 28⌉`.

| Resolution tier | Edge limit | Visual token limit |
|---|---|---|
| Standard | 1,568 px | 1,568 tokens |
| High-resolution | 2,576 px | 4,784 tokens |

The developer first finds out which tier the chosen model belongs to, then tests each photo against both numbers in that row. Failing either test triggers a resize, while a photo that passes both keeps its dimensions.